**Worked example: installing Claude in Chrome in the middle of a Claude Code task**

Priya has a Max plan, has signed in to Claude Code with `/login`, and uses Google Chrome without the Claude in Chrome extension, which Claude Code needs for browser automation. She types a browser task as a plain request:

```text
Go to code.claude.com/docs, click on the search box,
type "hooks", and tell me what results appear
```

Claude needs the browser and Claude Code detects no extension, so a prompt titled "Claude wants to use your browser" appears with three choices. "Not now" would continue without browser tools and allow Claude Code to ask again in a later session. "Don't ask again" would stop the prompt in future sessions. Priya picks "Install extension".

The extension's install page opens in her browser and a guided setup begins. She adds the extension, waits for it to connect, and selects "Continue with browser tools". Claude resumes the task in the browser.

A permission dialog that begins with `Claude in Chrome wants to` comes up before a browser action. Priya approves it with the option that allows all actions on that site for the session. Claude opens a new tab, and she watches the clicking and typing happen in real time in a visible Chrome window. Had the site shown a login page or a CAPTCHA, Claude would have paused and asked her to handle it manually.

If she had declined the prompt, she could have set up browser tools later by adding the extension and running `claude --chrome` in her shell.